**The `d` key in `/artifacts`**

In the list that Claude Code's `/artifacts` command shows, `d` deletes the selected artifact, a live page published from a session to claude.ai. The key works outside a cloud session, applies to an artifact you own, and takes effect after you confirm. Deletion is permanent. The artifact's link stops working for everyone afterward, and that includes you as the owner.